**Silence as a design goal in Claude Tag**

An assistant that can speak in a Slack channel without being asked also needs a way to decide when to stay quiet. Anthropic's position for Claude Tag, its product for adding Claude to Slack channels, is that "an annoying agent is worse than an unhelpful one." The company says it built Claude Tag to speak up only when doing so is useful, and that in most channels, on most messages, this means saying nothing.

Silence is one of the four moves available to Claude since the August 13, 2026 update. A short, verifiable answer that is new to the channel earns an inline reply. A message that deserves real time leads Claude to begin deeper work in a thread. A message that adds to a workstream Claude already has open is routed to that in-flight work. When nothing is called for, Claude says nothing.

Anthropic shapes these decisions by grading Claude's channel-by-channel choices against a rubric. The rubric rests on principles like the usefulness of the comment, Claude's confidence in the response, and whether a person is better suited to answer.

Attention is rationed too, in a way Anthropic compares to how people navigate Slack. Claude Tag follows a few channels closely and pays less attention to others until someone tags it in. Where Claude concludes, message after message, that it has nothing to add, it goes to sleep in that channel. An @-mention wakes it instantly.